Each month, a marketing manager hosts a large online presentation on Zoom and wants the numbers afterwards: event details, attendees, votes, audience questions and feedback. The contractor wiring this into her spreadsheet already holds the meeting report permissions and asks whether those are the ones listed.

Webinar reports have their own set. The granular scopes reference in the partner-built Zoom plugin for Claude, `granular-scopes.md`, lists these OAuth scopes (permission strings) for the webinar report endpoints:

- Webinar detail reports: `report:read:webinar`
- Webinar participant reports: `report:read:list_webinar_participants`
- Webinar poll reports: `report:read:list_webinar_polls`
- Webinar Q&A report: `report:read:webinar_qna`
- Webinar survey report: `report:read:webinar_survey`

Each takes `:admin` or `:master` at the end. For attendees, the contractor would request `report:read:list_webinar_participants:admin` or `report:read:list_webinar_participants:master`, not the meeting counterpart `report:read:list_meeting_participants`.